**How do I look up one specific RBAC group if I already have its ID?**

Send a GET request to the Claude API's Get RBAC Group endpoint and put the group's ID at the end of the path:

```
GET /v1/organizations/rbac_groups/{rbac_group_id}
```

The call retrieves the single RBAC Group that matches that ID and returns it as an `RBACGroup` object. Replace `{rbac_group_id}` with the real value, so that the full URL looks like `https://api.anthropic.com/v1/organizations/rbac_groups/rbac_group_012rppKaSVsmTo6NqRDXQXNF`.

Check your organization type before building on it: this endpoint belongs to the RBAC Groups API, which only Claude Enterprise organizations can use.